Every month, a language-learning startup generates a fresh bank of reading exercises, using about 4 million input tokens and 2 million output tokens on Claude Opus 4.8. The founder wants to know what the run costs and whether the bill can shrink without changing models.

The base price of Claude Opus 4.8 is $5 per million input tokens and $25 per million output tokens. At those rates the run costs $20 for input and $50 for output, or $70 in total. Output is five times as expensive per token, so it dominates this job. Because the exercise bank does not need live replies, it can go through the Batch API, where requests get a 50% discount on both input and output. The same run then costs $10 plus $25, or $35.